An action or listener in the email-agent demo's design reads stored UI state by passing a state ID, the unique identifier of a state instance, and has to allow for a null result, which means that the state doesn't exist:

```typescript
const state = await uiState.get<FinancialDashboardState>("financial_dashboard");
```

Here `FinancialDashboardState` is the TypeScript interface for that state. The UI State and Components Specification in anthropics/claude-agent-sdk-demos gives the operation as `uiState.get<T>(stateId: string): Promise<T | null>`.